Whether a Managed Agents agent has `bash`, `edit`, `read` or `write` switched on, and under which permission policy, is reported tool by tool. An entry gives the tool's `type` and `name`, a true or false `enabled`, and a `permission_policy` that is a `BetaManagedAgentsAlwaysAllowPolicy`, `BetaManagedAgentsAlwaysAskPolicy` or `BetaManagedAgentsAutoPolicy`. These entries form the `configs` array of the agent toolset, `type: "agent_toolset_20260401"`. That toolset is one possible element of the agent's `tools` array, next to MCP toolsets and custom tools, in the response of the Claude API's beta `POST /v1/agents` endpoint, which requires the `managed-agents-2026-04-01` beta header.